A developer at a small firm has spent months working with agents that write and edit software, and her manager now wants an agent for a different profession. She wonders how much of what works for code carries over, and she would like to hear from a team that has made a similar move.

One account comes from the Code with Claude session "What legal agents inherit from coding agents: lessons from Legora." In it, Jakob Emmerling, a Staff Software Engineer at Legora, presented three patterns that shaped the company's legal-AI agent. The first is what Legora could reuse from coding agents. The second is what it had to translate. The third is what it had to invent. She can watch the session recording and use the same three categories, reuse, translate and invent, to sort the parts of her own project.